A readable label such as `Claude Sonnet 4.x` is available for rate-limit groups that represent a family of models, while the other group types expose only an `id`. The label is meant for display and may change, whereas the group's `id` never does. In the public beta Anthropic Terraform provider, the `anthropic_rate_limits` data source returns this label as `display_name` inside `items.group.model_group`.

```hcl
data "anthropic_rate_limits" "model_groups" {
  group_type = "model_group"
}

output "labels" {
  value = data.anthropic_rate_limits.model_groups.items[*].group.model_group.display_name
}
```